**Q: `user_profile_id` in Claude Platform OAuth: is that the profile of the person who logs in?**

It identifies something different. A user profile is a record in your own Claude organization (your company's account with Anthropic), and it stands for one of your customers. When a customer links their Claude organization to your app, the resulting connection ties their organization to one of these user profiles.

User profile requests go to the Claude API at `https://api.anthropic.com`. The record has to be in your organization: the pushed authorization request and token endpoints return `invalid_request` for a `user_profile_id` that isn't an active user profile there. This meaning of the term is specific to Claude Platform OAuth, which is in beta.